**Don't I have to register `hooks/hooks.json` under `hooks` in `plugin.json` so Claude Code finds it?**

No, and you should leave it out. Claude Code loads `hooks/hooks.json` automatically, so the `hooks` field in your plugin's `plugin.json` shouldn't point to that file.

If you list it there anyway, the Claude plugin directory's checks give a warning. That result is milder than what a broken hooks file gets: invalid JSON in `hooks/hooks.json` blocks the plugin. To clear the warning, delete the reference from `plugin.json` and keep the file at `hooks/hooks.json`, with the folder name spelled in exactly that lowercase form.